Strict validation of responses, type information that programming languages can integrate with, guidance for clients and LLMs on parsing and using returned data, and better documentation and developer experience all come from one optional part of a tool definition. In version 2026-07-28 of the Model Context Protocol (MCP), a server obtains these benefits by describing the tool's structured output with a JSON Schema in the `outputSchema` property.